"Evaluations 101" is the first of the nine lessons in Anthropic's prompt evaluations course, published in the anthropics/courses GitHub repository. Anthropic recommends that learners begin with this lesson and start the course from the beginning. The reason it gives is that each lesson builds on key concepts taught in the previous ones.